When `kubectl` finds no pod for a sandbox whose `/workspace` files you want, self-hosted Claude Managed Agents on Kubernetes still lets you copy them. Use `jq` to derive a short-lived pod from the sandbox's pod template, preserving `runtimeClassName`, `nodeSelector`, `tolerations`, `imagePullSecrets` and `securityContext`, with the workspace claim attached read-only. Allow up to five minutes for readiness, archive the files, and remove the pod, which is named `copy-workspace-$SANDBOX`:

```bash
kubectl -n cma get sandbox "$SANDBOX" -o json | jq --arg volume "workspace-$SANDBOX" '{
  apiVersion: "v1", kind: "Pod", metadata: {name: ("copy-" + $volume)},
  spec: (.spec.podTemplate.spec | {
    runtimeClassName, nodeSelector, tolerations, imagePullSecrets, securityContext,
    automountServiceAccountToken: false, restartPolicy: "Never", terminationGracePeriodSeconds: 1,
    containers: [.containers[] | select(.name == "worker") | {
      name: "copy", image, resources, securityContext, command: ["sleep", "3600"],
      volumeMounts: [.volumeMounts[] | select(.mountPath == "/workspace") | .readOnly = true]}],
    volumes: [{name: "workspace", persistentVolumeClaim: {claimName: $volume, readOnly: true}}]})}' \
  | kubectl -n cma create -f - &&
  kubectl -n cma wait "pod/copy-workspace-$SANDBOX" --for=condition=Ready --timeout=5m &&
  kubectl -n cma exec "copy-workspace-$SANDBOX" -- tar -C /workspace -cf - . > "$SANDBOX.tar"
kubectl -n cma delete pod "copy-workspace-$SANDBOX"
```